Scanning an index to turn up candidates, running previously saved strategies, and tracking a single strategy as a paper trade, meaning a simulated one, are tasks covered by one entry in the Claude marketplace. That entry is QuanterLab, a plugin whose description says it performs them through the QuanterLab account belonging to the user.